`/design-sync` is the Claude Code command that creates a Claude design system from a design system that already exists as React components. Run it in Claude Code:

```
/design-sync
```

The command reads the tokens and components directly. It works best for product design systems that live in code. Claude design systems are in beta on Pro, Max, Team, and Enterprise plans, and on Enterprise they stay off until an owner turns them on.